A startup founder finds the Sprinto plugin in the Claude marketplace and assumes that being listed there means Anthropic has tested and guaranteed every tool, from `action__ADD_POLICY` to `action__APPROVE_RISK_V2`. His cofounder isn't so sure.

The cofounder is right. The Sprinto listing carries this warning: "Only use plugins from developers you trust. Anthropic does not control which tools developers make available and cannot verify that they will work as intended or that they won't change."

Three points follow from that text. The developer, not Anthropic, decides which tools are available. Anthropic cannot confirm that those tools behave as intended. And the tools may change. The founder's decision therefore comes down to whether he trusts the developer of the Sprinto plugin before using it.